A security manager at a game studio is tired of arguing with developers over whether an AI-reported bug is real. She wants one clear test that settles it.

Anthropic's guide "Using LLMs to secure source code" (May 27, 2026) describes an offensive-security team that adopted such a test. The team built a harness that gives the agent a test bed and applied a simple verification rule: a finding is a true positive only if the agent can build a proof of concept (PoC), a working demonstration of the exploit, and run it on the test bed.

After six weeks, that team's own assessment was that "the biggest efficacy lever has been giving the model test beds, live systems, and running the PoCs." Following this pattern, the manager would give the agent a running copy of the system and count only the findings it can demonstrate there.